**`prefix_mismatch_behavior`**

`prefix_mismatch_behavior` is a Claude API setting, documented on September 1, 2026 and available with the `thinking-binding-controls-2026-08-01` beta header. On Claude Fable 5.1, the API checks that nothing before a replayed thinking block has changed. This setting decides what happens to blocks that fail that check: the API either rejects them or drops them.